**Q: I'm poking around the Claude Agent SDK hosting cookbook and can't figure out where conversations are saved when it runs on Kubernetes. Is it a database, a volume, something else?**

They're saved to a directory inside the pod. `server.py` persists transcripts to `CLAUDE_CONFIG_DIR=/data`, along with its caller-ID → SDK-ID map. In the Kubernetes tier (Tier 3, one pod per session), `/data` is the pod's ephemeral filesystem, so its contents last only as long as the pod does. Redis also appears in this deployment, but for a different job: the gateway uses it to look up which pod IP handles each session and which tenant owns it.